A team that lets an agent keep notes across sessions eventually needs a record of every edit and a way back to a prior state. Claude Managed Agents memory stores (public beta) supply both. Each memory is one text file in the store, and creating, updating or deleting it leaves behind a snapshot that is immutable. That snapshot is called a memory version, and its ID has the form `memver_...`.